# Network team checklist: console-managed Claude for Microsoft 365

Work through this list before an Owner or Primary Owner turns on sign-in from the Claude add-in for Excel, PowerPoint, Word, and Outlook in the Enterprise Admin Console.

## Domains to allow

Allow the add-in's third-party platform domains, and add these:

```text
claude.ai
assets-proxy.anthropic.com
api.anthropic.com
hcaptcha.com
*.hcaptcha.com
challenges.cloudflare.com
```

Organizations that use single sign-on need two more:

```text
api.workos.com
sso.claude.com
```

## Gateway, if you use one

- [ ] Members' tokens are accepted as `Authorization: Bearer`.
- [ ] CORS is allowed from `https://pivot.claude.ai`.
- [ ] The CORS rules include the `authorization` header.

## IP allowlisting for Claude, if you use it

- [ ] The allowlist holds the public IP addresses that members connect from.

## Tenant restrictions, if you use them

Tenant restrictions keep members from signing in to the add-in with personal plans or with organizations you haven't allowed.

- [ ] A proxy with TLS inspection is in place, because the feature depends on one.
- [ ] The allowed list includes this organization's ID. To find it, open the Connection page, look under "Desktop sign-in", and copy the "Value".

Record the coverage gap when you report this item as done. Tenant restrictions apply only to traffic that goes through the proxy. A member can still authorize a sign-in from a device or network that doesn't use it, such as a phone or a home network.